`modernize-transform`, the command in Anthropic's Code Modernization plugin that rewrites one legacy module, classes any token, password or session cookie found in a recorded response as a secret. Such responses are captured when Claude records baselines from the old system. Claude is told to replace the secret with a fixed fake value before anything is saved, and never to print it.